A product lawyer at a consumer app company is reviewing a launch whose plan includes a new homepage, an email campaign and several comparative slogans. She wonders whether her general launch review will dig into all that advertising copy or whether it belongs somewhere else.

The launch-review skill in the product-legal plugin of Anthropic's claude-for-legal GitHub repository routes this work onward. When a launch has a substantial marketing component, the skill tells Claude to hand off the claims section to marketing-claims-review, the plugin's workflow for reviewing marketing claims before ship. The condition is that the marketing component is substantial. The lawyer starts the main review with a tracker ticket ID:

```
/product-legal:launch-review PROJ-1234
```

The handoff is the last of the six numbered steps at the top of the skill, coming after the review memo is produced in house format.